# `$CLAUDE_PROJECT_DIR` in the self-hosted Stop hook

`$CLAUDE_PROJECT_DIR` names the directory that `stop-hook-nudge.sh` examines. That script is the reference Stop hook for Claude Code self-hosted sessions (public beta, Team and Enterprise plans), and it prompts Claude to commit and push when a response finishes. It exits silently in two cases, when the directory isn't a git repository and when the repository has no remote:

```sh
d="$CLAUDE_PROJECT_DIR"
git -C "$d" rev-parse --git-dir >/dev/null 2>&1 || exit 0
[ -z "$(git -C "$d" remote 2>/dev/null)" ] && exit 0
```